While cleaning up an old upload script, an engineer at a tutoring company finds an extra header that someone added long ago. The script sends grading rubrics for the company's agents, and he asks whether the header can go.

It can. Anthropic's Files API, which Claude Managed Agents uses for rubric files and inputs, is out of beta according to the `cma-primitives.md` inventory in the `anthropics/launch-your-agent` repository, refreshed on 2026-09-21. Uploads go to the same endpoint and no longer need the `files-api-2025-04-14` header:

```
POST https://api.anthropic.com/v1/files
anthropic-version: 2023-06-01
```

Leaving the header in breaks nothing, since requests that still send `files-api-2025-04-14` keep working. Those requests receive the older response shapes, however. If his script parses the response, he should check that parsing when he removes the header.